Need 256- or 512-value vectors, or larger ones with 2048 values? Most Voyage AI embedding models support all three sizes in addition to their 1024 default. Three models are locked to 1024 and offer nothing else: the finance model `voyage-finance-2`, the legal model `voyage-law-2`, and the earlier multimodal model `voyage-multimodal-3`. Watch also for the open-weight `voyage-4-nano`, which supports the same four sizes but uses 2048 as its default embedding dimension rather than 1024.